**The Zoom authorize request in web-based OAuth**

`GET https://zoom.us/oauth/authorize` is where a user lands after clicking "Add" in the Marketplace during a Zoom App's initial install. The Zoom plugin's Zoom Apps SDK OAuth reference shows the request with six parameters:

```
GET https://zoom.us/oauth/authorize
  ?client_id=YOUR_CLIENT_ID
  &response_type=code
  &redirect_uri=YOUR_REDIRECT_URI
  &code_challenge=CHALLENGE
  &code_challenge_method=S256
  &state=RANDOM_STATE
```

Here `code_challenge` carries the PKCE (Proof Key for Code Exchange) challenge, `code_challenge_method` is set to `S256`, and `state` holds a random value. This request opens the web-based OAuth flow.